"Couldn't switch to the required organization" and "Waiting to switch to the required organization" are messages that people can see in standard Claude Desktop when other accounts are blocked. Both mean the app couldn't move the account to one of its allowed organizations. Claude Desktop tries again on its own. The person can also reopen the app, or log out and sign in again.